The code execution tool in the Claude API gives Claude a secure, sandboxed container in which it can run Bash commands and work with files. Claude can create and edit files there, and that includes writing code. With these abilities it can analyze data, build visualizations, carry out complex calculations, run system commands and process files that were uploaded, all inside the API conversation. A request enables one version of it with this tool definition:

```json
{"type": "code_execution_20250825", "name": "code_execution"}
```